`anthropic_access` is the event type that records a person at Anthropic viewing an organization's data. One is created each time a reviewer does so, provided that Access Transparency, the feature that keeps this record, covers the access. Checks by Anthropic's automated safety monitoring, which screen prompts and responses for misuse with no person looking, produce no such event. Access Transparency also has limits: it does not cover every piece of data in an organization.